At an advertising agency, an account lead receives a one-page client brief on Monday and needs polished campaign visuals by the end of the week. Getting there usually takes several rounds: making first drafts, fixing them, and tightening the final versions. fal Agent, the Claude-powered creative agent from the generative media platform fal, is built for this path. fal's Claude Marketplace listing says the agent helps teams turn briefs into finished content using natural language. It does this by orchestrating multi-step workflows, meaning it coordinates a sequence of steps that generate, edit and refine creative assets. The account lead's team can hand over the brief in ordinary words, and fal Agent manages the chain from generation through editing to refinement.